Each Monday, a customer support lead pastes her team's report template into Claude, then copies in numbers from the help desk system by hand.

A Claude plugin can cover both chores with two kinds of component. A skill is a set of instructions Claude follows when a task matches, such as a team's process for a weekly report, so it stands in for the pasted template. An MCP connector gives access to an external tool or data source, and she adds or connects it under **Connectors** on the plugin's page.

Skills, commands (named actions), and MCP connectors all work in chat, Cowork, and Claude Code. The exception is a local connector, which runs a program on a machine rather than reaching a service over the internet. That kind doesn't work in chat.